**Q: My understanding is that futures go through the equity vol surface tool in the LSEG plugin's `/analyze-option-vol`, even though they have their own symbol format. Correct?**

That is correct. The `/analyze-option-vol` command in the LSEG Financial Analytics Plugin tells Claude to work out the asset type while gathering input, so that it selects the right volatility surface tool. There are two choices. Equities, indices and futures all use `equity_vol_surface`, and FX uses `fx_vol_surface`. A futures underlying written in RICROOT format, such as "ES@RICROOT", therefore goes to the same tool as an index such as ".SPX@RIC". A currency pair like "USDJPY" is routed to `fx_vol_surface` instead.